Why would one Claude API project drain a Claude Max plan's $100 USD monthly credit while another leaves most of it unspent? The main explanations are which model each project uses and how frequently each one runs, the two chief drivers of monthly cost. The same is true for credits from Ultra and Team plans. A developer can follow the resulting spend in the Claude Console at `platform.claude.com/spending/cost`, the Cost page.